The Qt/GTK Integration (Linux) example in the Zoom plugin for Claude gives three instructions for native UI apps that use the Zoom Video SDK for Linux. First, the app should integrate SDK init/join, meaning the SDK's initialization and join steps, into its own lifecycle. Second, it should render video into its window surface. Third, it should handle threading carefully. The example belongs to the plugin's video-sdk skill in the anthropics/knowledge-work-plugins repository on GitHub.